An administrator who copies `Opus 5.5` from the model picker of Claude Desktop on third-party (3P) into the block list will find that no Claude model gets turned off. That text is a display name. Anything other than a family name or a Claude model ID affects only a model whose ID is exactly that text, which is how a gateway routing alias is turned off. The ID `claude-opus-5-5` is the form that blocks that version in `deniedModels`, a key that needs version 20.10192.0 or later.